A business journalist has sales totals for each quarter but keeps reopening the filings for background: whether margins moved, what management expected next, and what launched. He wants that material collected during the first pass.

The Claude Cookbook recipe "Using Haiku as a sub-agent" (March 13, 2024) shows how a prompt can request it. In that Python example for the Claude API, Claude Opus 5.5 generated a prompt for Claude Haiku 5.5 sub-agents, model calls that each read one Apple earnings PDF. Its sixth section, "Supplementary context (if available)", asked for gross margin for Products, Services and in total, with percentages; forward-looking commentary or guidance about upcoming net sales; notable product or service launches during the quarter; and sequential, quarter-over-quarter comparisons that the document itself states. The same prompt told the model to write "Not reported in this document." for missing items. The journalist can add a similar optional section to his prompt.